**Code review: fanning out Claude Haiku 5.5 calls and merging the results**

The Python code under review follows the Claude Cookbook recipe "Using Haiku as a sub-agent" (March 13, 2024). It runs one sub-agent, meaning one Claude API call with a narrow job, for each of Apple's quarterly earnings PDFs.

```python
MODEL_NAME = "claude-haiku-5-5"

# Last two lines of extract_info(pdf_path, haiku_prompt):
#   response = client.messages.create(model=MODEL_NAME, max_tokens=2048, messages=messages)
#   return "".join(block.text for block in response.content if block.type == "text"), pdf_path

def process_pdf(pdf_path):
    return extract_info(pdf_path, haiku_prompt)

with ThreadPoolExecutor() as executor:
    extracted_info_list = list(executor.map(process_pdf, pdf_paths))

extracted_info = ""
for info in extracted_info_list:
    extracted_info += (
        '<info quarter="' + info[1].split("/")[-1].split("_")[1] + '">' + info[0] + "</info>\n"
    )
```

**On the wrapper.** `process_pdf` takes only a path and supplies `haiku_prompt` itself, so all the PDFs are processed with an identical prompt. `ThreadPoolExecutor`, from `concurrent.futures`, runs the calls concurrently.

**On the request.** Each thread calls `client.messages.create` with the model `claude-haiku-5-5` and `max_tokens=2048`. Earlier in its body, `extract_info` turns the PDF into base64 PNG pages with the helper `pdf_to_base64_pngs` and places them in `messages` together with the prompt.

**On the return value.** Keep the tuple. `info[0]` is the extracted text and `info[1]` is the path of the PDF that produced it. The merge loop needs both, so returning only the text would break the labeling.

**On the labels.** The loop wraps every extraction in XML tags such as `<info quarter="Q4">...</info>` and appends it to one string. The label comes from the file name: `split("/")[-1]` drops the folder, and `split("_")[1]` picks the second underscore-separated piece. `FY23_Q4_Consolidated_Financial_Statements.pdf` therefore yields `Q4`. Anyone reusing the loop should check that their file names follow that pattern.